A user of monday who wants a personal assistant for every task is pointed to one feature in particular. According to monday's Claude Marketplace listing, this assistant is aware of what the person is currently working on and helps them finish it. Its name is Sidekick, and it is one of the capabilities the listing names for monday, an AI workspace powered by Claude.